A missing **Link account** button in the Verification Portal for Claude Platform may tempt you to change organizations until it appears. Don't do that, because you'd be unable to move the resulting link afterward. The right routes are Anthropic support or someone who administers every organization that is linked to yours in the portal, who can link the cloud account for you. The message that accompanies this state is “You have view-only access here”.